A bakery owner spends her mornings away from the screen and wants her phone to make a recognizable noise when an alert arrives, instead of the same chime she hears all day. She already works with Claude and wonders whether it can send that kind of alert.

Vybit Notifications, a listing in the plugins section of the Claude marketplace, addresses this. It integrates Claude with the Vybit notification platform, and its stated purpose is to "Send push notifications with personalized sounds via the Vybit platform." The alerts go out through Vybit, and the plugin is what connects Claude to that platform. She can find the listing at claude.com/marketplace/plugins/vybit-notifications, where an "Add to Claude" link opens in a new tab.